A fashion resale app lets sellers discuss garment photos with Claude over several days. Its CDN signs each photo link with a token that changes nightly, so yesterday's message now carries a different address. To be safe, the developer has been restarting the conversation every morning and discarding Claude's earlier reasoning.

The restart can go. With preserved thinking on the Claude API, earlier `thinking` blocks are sent back and pass a prefix check that looks for changes in the conversation before them. A rotated or re-signed URL for an image or document is not treated as a change, provided it serves the same bytes. The app can swap fresh signed links into old messages and keep the thinking blocks. The condition is about content: if the new link delivers a recompressed, cropped or replaced photo, the bytes differ and this allowance no longer applies.